When Claude Code says transcript saving is off and you never chose that, check how `claude` was launched. Your shell profile, a wrapper script, or a parent process may have exported a variable that the session picked up. Delete it from the launching shell or script and begin a fresh session; what you have already typed in the affected one will not be saved after the fact. The variable to look for, named in the notice itself, is `CLAUDE_CODE_SKIP_PROMPT_HISTORY`.